A supervisory analyst must sign off on whether a stock recommendation stays the same after a quarter with good revenue and soft margins. Step 11 of the earnings-analysis skill's workflow, in the earnings-reviewer plugin of Anthropic's financial-services repository, assesses rating impact through three cases. When results are significantly better than expected and guidance is raised, an upgrade is considered. When results are significantly worse and guidance is cut, a downgrade is considered. When results are inline or mixed, the rating is usually maintained.

The decision also weighs three other things: the stock reaction (up, down or flat), valuation (expensive or cheap relative to the new estimates), and risk/reward (whether the asymmetry has shifted). Her mixed quarter points toward maintaining the rating, subject to those checks. The repository states that its agents do not make investment recommendations and that every output is staged for human sign-off.